Anthropic's on-demand webinar "From Claude Code to an AI-native SDLC" covers, as the last of its four listed lessons, how to run one real feature through the new process in a hands-on workshop. The new process is the AI-native software development lifecycle (SDLC) named in the title, which Anthropic's Applied AI team describes as running in the organization's own environment, under its own controls.